**My eval case lists `Read`, so Claude can read my datasets in `/data`, right?**

Listing `Read`, `Glob`, or `Grep` alone doesn't pre-approve every path on the machine in `claude plugin eval`. To pre-approve reads under another folder, grant a `Read` permission rule whose path begins with a double slash:

```bash
claude plugin eval . --allow-tools "Read(//data/**)"
```

On native Windows, the equivalent grant for `C:\data` writes the drive letter as part of the path:

```bash
claude plugin eval . --allow-tools "Read(//c/data/**)"
```

Like other `--allow-tools` grants in Claude Code plugin evals, it applies to every case in the run.